A freelance developer named Tomás has spent years tuning his shell prompt and misses it whenever he works inside Claude Code. He would also like to see what a session is costing him as he goes.

The customizable status line fits both wishes. Claude Code introduced it in version 1.0.71 (August 7, 2025) as a way to add your terminal prompt to Claude Code, and Tomás sets it up by typing one command:

```
/statusline
```

The status line input, meaning the data that Claude Code supplies to the status line, grew in two later releases. Session cost info was added in version 1.0.85 (August 19, 2025), and `exceeds_200k_tokens` followed in version 1.0.88 (August 22, 2025). For cost information Tomás therefore needs 1.0.85 or later, which `claude --version` can confirm.